To have a shared system prompt cached for `claude-opus-5-6` before the first user shows up, a Python application sends one request that generates nothing. The system prompt is passed as a list of blocks so that the breakpoint can sit on it, and the user turn is just `"warmup"`. Getting back `content` of `[]` and `stop_reason` of `"max_tokens"` is normal for this call, which is the prompt cache pre-warm pattern built on `client.messages.create`.

```python
client = anthropic.Anthropic()

response = client.messages.create(
    model="claude-opus-5-6",
    max_tokens=0,
    system=[{"type": "text", "text": "...", "cache_control": {"type": "ephemeral"}}],
    messages=[{"role": "user", "content": "warmup"}],
)
print(response.usage)
```